The Security posture endpoint of the Compliance API returns current results for an organization's recommended security controls. In its response, one case departs from the usual meaning of a Completed attestation, a person's statement that a control is in place. If the control is automatic, meaning its current value is checked against a recommended value, and that check fails, the endpoint reports the control as `failed` despite the Completed attestation.